Ingrid runs a small vineyard and uses Claude in her browser mostly for winter paperwork. During harvest she won't touch the office computer for about six weeks, and she wonders whether she will still be signed in when she comes back.

Logging in at claude.ai creates a session, and on the Claude web app that session has a duration of 28 days. The duration determines how long a person remains logged in to their Claude account while inactive on the web app. Six weeks without any activity is longer than 28 days, so Ingrid should expect to log in again afterward. An absence of two weeks would fall inside the window. The 28 days aren't fixed from the original login, because taking an action on claude.ai, such as reloading the page, refreshes the session.